A mobile developer notices that the channel's regular status report hasn't appeared all afternoon, and she wonders whether the job has crashed.

If her channel uses the weather routine from Anthropic's oncall-kit, silence is expected. The weather routine is a scheduled status report, and it posts to the channel only when something on a fixed event list happens. With no event there is no post. `ONBOARD.md` says silence means "nothing you care about changed", not "the routine is down". The full report still updates every cycle at the link pinned in the channel, so she can check it there.

Suppose something did happen that she thinks should have produced a post. The kit calls that a gate-list bug. She raises it, and the gate list is amended by pull request like any other playbook.